Halfway through each test conversation, a wedding-planning agent produces a seating diagram and a guest-list file. The person grading its eval keeps a folder window open beside the transcript and guesses which file came from which message.

In the hillclimb state schema (v2), the format behind the eval report `report.html`, a transcript entry is a `Turn`, and a `Turn` accepts an optional `attachments` array of `Attachment` objects. It is meant for artifacts produced or consumed at that turn, such as files the model wrote or plots it generated. They render directly below that turn's content. Each attachment needs a `ref`, which is a path relative to the flow root, a `data:` URI or a URL. The `kind` is inferred from `ref` when omitted.

```json
{
  "role": "assistant",
  "content": "Here is the seating plan.",
  "attachments": [
    {"kind": "svg", "ref": "out/seating.svg", "alt": "Table layout"},
    {"ref": "out/guests.json"}
  ]
}
```